A numeric constant hard-coded in `simulate.py` has to be documented if it affects the result, just like each parameter, failure mode, scenario and design constant in `params.json`. For all of them Claude writes a self-explanatory entry with a `display_name`, `description`, `category` and `type`, the `distribution` as implemented, the `base_value`, `low` and `high` bounds (90% interval or admissible range), plus `is_key`, `evidence`, `sensitivity` and `code_ref`. These entries make up `parameter_metadata.json`, which the Clinical Trial Forecast skill's `sim_finalize` prompt in the anthropics/life-sciences repository specifies.